Inserting availability in Zoom Scheduler is covered by the granular OAuth scope `scheduler:write:availability`, patching it by `scheduler:update:availability` and deleting it by `scheduler:delete:availability`. Reading is split in two: a get uses `scheduler:read:availability`, while a list uses `scheduler:read:list_availability`. All five can also carry an `:admin` suffix. The Zoom plugin's `granular-scopes.md` file collects these operations in its Zoom Scheduler table titled "availability".